**Pairing session transcript: adding tool support to a Java chat window for Claude**

*Mira's chat window prints Claude's text as it streams through the Anthropic Java SDK. She now wants to act on tool calls, which are Claude's requests to run a function.*

**Mira:** My loop digs out the text in three moves. `event.contentBlockDelta()` on each `RawMessageStreamEvent`, then `delta().text()` on the delta event, then `textDelta.text()` for the string. I can't see the tool calls from there.

**Tomas:** Those moves keep text only. Add a `MessageAccumulator`, the helper that rebuilds the whole message from the events. Get one from `MessageAccumulator.create()` before you open the stream, and give every event to `accumulate`.

**Mira:** Does that replace my printing?

**Tomas:** No, both fit in one pipeline:

```java
MessageAccumulator accumulator = MessageAccumulator.create();
try (StreamResponse<RawMessageStreamEvent> streamResponse = client.messages().createStreaming(params)) {
    streamResponse.stream()
        .peek(accumulator::accumulate)
        .flatMap(event -> event.contentBlockDelta().stream())
        .flatMap(deltaEvent -> deltaEvent.delta().text().stream())
        .forEach(textDelta -> System.out.print(textDelta.text()));
}
Message message = accumulator.message();
```

**Mira:** Why is `peek` at the top?

**Tomas:** The events are still raw at that point. After the two `flatMap` steps only text deltas are left. Let the stream run to its end as well, or `message()` throws.

**Mira:** Then I take the tool call from `message` and run it.

**Tomas:** Look at two things first: `stopReason()` and the input. Suppose your calendar tool needs a date and the input reads `{}`. That empty object is what comes back when the input was cut off, and also when it wasn't valid JSON.

**Mira:** So `{}` doesn't tell me that Claude meant to send nothing.

**Tomas:** Right. Make both checks before the tool executes.